At a community theater, a volunteer types what the actors say during online readings. Ingrid, who develops the theater's Windows meeting app, needs to know when the volunteer has been given the typing job, when a typed line comes in, and when the status of the typing feature changes.

The Zoom Windows Meeting SDK calls this feature manual closed captions, and its event interface `IClosedCaptionControllerEvent` has three callbacks for it, shown in the Zoom plugin's Windows captions guide:

```cpp
virtual void onAssignedToSendCC(bool bAssigned) override;

virtual void onClosedCaptionMsgReceived(
    const zchar_t* ccMsg,
    unsigned int sender_id,
    time_t time
) override;

virtual void onManualCaptionStatusChanged(bool bEnabled) override;
```

`onAssignedToSendCC` is called when the user is assigned to send closed captions. `onClosedCaptionMsgReceived` is called when a manual closed caption arrives, carrying the message, a sender ID and a time. `onManualCaptionStatusChanged` is called when manual caption status changes. Ingrid overrides all three in her listener class.